**Decision guide: which runner to start from, and what to change**

The Claude Cookbook recipe "Async multi-agent orchestration", published June 8, 2026, offers two multi-agent patterns in Python, built on the public Anthropic SDK and `asyncio` with `MODEL = "claude-opus-4-8"`. Both share the `Hub` class, which delivers messages between agents, and the `run_agent` function, which runs one agent.

**Is the set of agents known in advance?** Start from `run_team`. It runs a fixed N-agent team whose members message each other as peers.

**Should a lead create and dismiss helpers as it works?** Start from `run_spawn_lead`, which gives the lead tools to spawn subagents, check on them and cancel them.

`Hub`, `run_agent` and those two runners are all the scaffolding needed. Two things remain yours to replace.

*The task.* In `run_spawn_lead`, the plan is ordinary prose in the lead's first user turn:

```python
first_user_turn=(
    "Spawn three helper agents. Instruct each to sleep a different number of seconds "
    "(1, 2, 3), report back to you 'done, slept Ns', then wait for your further "
    "instructions. After that, check that they're running, collect all three reports, "
    "then dismiss all three helpers. Finish with a one-line summary."
),
```

Rewrite that text to describe the real job.

*The tools.* Each domain tool needs two additions to the `run_agent` call: its definition in `tools` and its handler in `extra_dispatch`, the map from tool names to Python functions.

To see the effect of a change in the notebook, run `answer = await run_spawn_lead()` for the lead's final answer, then call `print_trace()` for a summary of tool calls by agent.